`restrict` is a `guest_policy` value to look for before you apply a Terraform configuration for Claude Tag (beta API, Claude Enterprise organizations only). The Anthropic provider clears `guest_policy` when a channel or workspace resource leaves it out of `settings`, and the channel or workspace then inherits the setting. When the cleared value was `restrict`, Claude can end up answering while a Slack guest is in the channel.